**Windows user here, PowerShell only. Can I just drop the `env -u ANTHROPIC_BASE_URL` part that my Linux coworkers put in front of `ant auth logout`?**

Replace it instead of dropping it. PowerShell has no `env` command, so the equivalent for Anthropic's `ant` CLI is:

```powershell
$env:ANTHROPIC_BASE_URL = $null; ant auth logout
```

The first half matters because, from `ant` 2.9.0, logout revokes your tokens at the profile's saved `base_url` or else at `ANTHROPIC_BASE_URL`. Clearing the variable keeps the tokens from reaching a proxy or gateway named there.

Open a new PowerShell window for this. Unlike the `env -u` form, the assignment clears the variable in the window where it runs, so later commands in that window would no longer see it.